**Built-in servers are managed configuration only**

Built-in servers in Claude Desktop on third-party (3P) deployments, the Microsoft 365, web search, and GitHub MCP servers that ship in the app, are controlled entirely through managed configuration. A built-in server activates only from a `managedMcpServers` entry. Users cannot add one on their own, and they cannot remove one that an administrator has deployed.